The `k12-lesson-differentiation` skill from Anthropic sorts social studies requests into four scenarios according to where the lesson to be adapted comes from. In Scenario A the lesson was produced or discussed earlier in the conversation, and Claude is told to use it directly without re-asking. Scenario B is an uploaded lesson, and Scenario B2 is a lesson linked by URL. In Scenario C no lesson is present, so Claude asks before proceeding, and also asks for the state if that is unknown.